**The `view` query parameter**

`view` is an optional query parameter, of type `BetaManagedAgentsMemoryView`, on the Claude API's beta memory store endpoints. It decides whether a `memory` or `memory_version` in the response includes its `content`. Retrieve operations default to `full`. List, create and update operations default to `basic`. One limit comes with `full`: list operations then return at most 20 items per page. An Update a Memory call that asks for the content back looks like this:

```
POST /v1/memory_stores/{memory_store_id}/memories/{memory_id}?view=full
```